**Where to look when an MCP server will not connect**

Finding out why a local Model Context Protocol (MCP) server is not connecting includes reading log files, so you need the right folder. On a Linux machine, it is `~/.config/Claude/logs`. A Windows user opens `%APPDATA%\Claude\logs`, and a macOS user opens `~/Library/Logs/Claude`. Each of these is the directory where Claude Desktop stores its MCP-related logs on that platform.